An equity research associate discovers that her capital spending line has been multiplying revenue by the depreciation percentage in all five forecast years. One reference was a row off, and it had been copied across.

The dcf-model skill in Anthropic's financial-services repository gives Claude a procedure against this in the free cash flow build of a discounted cash flow (DCF) model. It marks as critical that row references point to the correct assumption rows and that formulas are tested immediately after creation. Before writing formulas, Claude is to confirm that the row numbers match the actual layout, then test one column before copying across.

The skill's example references, based on layout planning, are:

```
$E$21 = D&A % assumption
$E$22 = CapEx % assumption
$E$23 = NWC % assumption
E29   = Revenue for year
E45   = NOPAT for year
```

These are the positions to check against the real sheet.